**A user's activity in one project sits in `chat_metrics` on Monday and somewhere else on Tuesday. Why does it move, and is anything counted twice?**

Nothing is doubled. When you filter user activity by project in the Claude Enterprise Analytics API, each day's project activity is counted in exactly one place. If the user sent a chat message that day in Chat and Cowork unified (claude.ai chat with Cowork's features), all their project activity goes to `chat_cowork_unified_metrics.chat`. On any other day it goes to `chat_metrics`. Your user most likely sent a unified chat message on Tuesday and none on Monday, so read both locations.

The filter accepts IDs of classic projects only. An ID that starts with `chan_`, the prefix used by the new projects experience, returns a 400 error.